**Building a read-only dashboard of our Claude project tags. What GET requests does the Admin API offer?**

You have four, all under `https://api.anthropic.com/v1/organizations/apps`:

```
GET /project_tag_keys
GET /project_tag_keys/{project_tag_key_id}
GET /project_tag_keys/{project_tag_key_id}/values
GET /projects/{claude_project_id}/tags
```

In order, they are List Project Tag Keys, Get Project Tag Key, List Project Tag Values and Get Project Tags. The first two describe your organization's tag keys, either as a list or one at a time by ID. The third lists a key's values, and the last returns the tags on a single project. These endpoints belong to the project tags beta, whose header is `ce-project-tags-2026-10-09`.